During a demo of a food-bank inventory agent, two surprises came up. The agent had every tool from the warehouse's outside server, though nobody had listed any, and even a simple stock lookup asked a person for approval.

Both are defaults of the MCP connector in Claude Managed Agents (beta, header `managed-agents-2026-04-01`). Take a minimal toolset for a Model Context Protocol (MCP) server:

```json
{ "type": "mcp_toolset", "mcp_server_name": "warehouse" }
```

With nothing else set, all tools that the server exposes are enabled. The permission policy is `always_ask`, which requires user approval before each tool call. To change that, the developer sets `permission_policy`, which entries in the toolset's `configs` array accept for individual tools. Amazon Bedrock has a different default permission policy, so the same demo there should not be assumed to behave this way.